`"standard_only"` is the value of the Claude Messages API's `service_tier` parameter that restricts a request to standard tier capacity. It matters for organizations holding a Priority Tier commitment, whose requests otherwise use Priority Tier (the tier served ahead of all other requests) by default. With the Anthropic Python SDK:

```python
client = anthropic.Anthropic()

message = client.messages.create(
    model="claude-opus-4-8",
    max_tokens=1024,
    messages=[{"role": "user", "content": "Draft a test summary."}],
    service_tier="standard_only",
)
print(message.usage.service_tier)
```

The last line prints the tier assigned to the request. Service tiers are legacy, and Priority Tier commitments are no longer sold.